Rocket Money built a blueprint and harness for its Claude-based assistant Rowan that Aaron Dignan, VP of Product & AI, called "a little unusual." He told Anthropic the reason is the domain: "But we're in finance. Our accuracy needs to be 100%." When the team does not get the output it wants, it can trace exactly where things went wrong to a specific classifier or a specific call, and fix the problem for everyone.